**`user.mcp_elicitation_response` and its three response types**

`user.mcp_elicitation_response` is the event an application sends in Claude Managed Agents on Amazon Bedrock (beta) to answer an `agent.mcp_elicitation` event. An elicitation is an MCP server's request that a person act, for example by signing in or giving consent at a link, before a tool call can finish. The answer's `response.type` is `accept`, `decline` or `cancel`. A `decline` records that the person said no, and a `cancel` records that the person left without choosing. Either of those two ends the waiting tool call with an error result.